**Q: How do I take a Claude Tag Bundle off a Slack channel, and what happens if my cleanup script sends the request a second time?**

Use Detach Bundle in Anthropic's beta Organization API, which detaches a Claude Tag Bundle from a Slack channel or a Slack workspace. The `target_id` in the path identifies the Bundle Target, meaning the Bundle's attachment to that channel or workspace:

```http
DELETE /v1/organizations/claude_tag/bundles/{bundle_id}/targets/{target_id}
```

A repeated detach returns 404, so your script should expect that status on the second request. After the detach, Get Bundle Target, a `GET` on the same path, also returns 404 for that Bundle Target.